**The refused output had two paragraphs, and the new model rewrote only the second. Why the uneven treatment?** *The order was paragraph one, a tool call with its result, paragraph two, refusal. Resumable Messages is enabled.*

The position of the tool result explains it. In a Resumable Messages turn (a Claude API beta, header `resumption-2026-10-08`), the model that takes over after a refusal sees the refusing model's text only if a tool result comes after that text. Paragraph one precedes a tool result, so the new model saw it. Nothing of the kind follows paragraph two, so the new model never saw it and started that text again after the `fallback` block, the block that marks the handover. Hide the earlier paragraph two from your users, and keep it in `messages`.